The US National Provider Identifier (NPI) Registry is described, in the Claude marketplace listing called "NPI Registry", as "containing information about all HIPAA-covered healthcare providers in the United States." The listing gives that description while presenting the NPI Registry Connector, which lets Claude access the registry. Two qualifiers define the scope it states: the providers are covered by HIPAA, and they are in the United States.